**Why code runs slowly, and what fixing it can gain**

Anthropic's October 6, 2025 article "Optimize code performance quickly" names five common causes of slow code. The first is the algorithmic bottleneck, such as O(n²) complexity from nested loops, where the work grows with the square of the input size n. The second is the N+1 database query problem, which arises when database calls are made inside loops. The remaining three are inefficient database queries that don't use indexes properly, a lack of caching for repeated operations, and redundant data processing.

These causes have to be located before they can be removed, and the article offers two ways to do so with Claude. A developer can paste a suspicious function into Claude.ai, the web interface, for immediate analysis. Alternatively, Claude Code, the agentic terminal coding tool, can scan an entire codebase for performance issues.

The payoff from a fix is not fixed. According to the article, the size of the gain depends on the starting point, and it gives two cases. Eliminating N+1 queries can reduce response times from seconds to milliseconds, often a 10-100x improvement. Replacing an O(n²) algorithm with an O(n) implementation, in which work grows in proportion to the input size, behaves differently: the gains are dramatic with large datasets, while the difference is minimal with small ones. In the second case, the amount of data the code handles decides how much the rewrite is worth.